**Q: I've been assuming that creating a memory at a path that already exists works like an upsert and replaces the old text. Is that right for Managed Agents memory stores?**

No, create never overwrites. In the memory stores beta of Claude Managed Agents (stores that keep agent information across sessions), `POST /v1/memory_stores/{memory_store_id}/memories` makes a memory at the `path` you give it, and it won't replace one that is already there. Changing an existing memory is the job of a different endpoint, `POST /v1/memory_stores/{memory_store_id}/memories/{memory_id}`, which addresses the memory by its ID. With the Python SDK the edit looks like this:

```python
client.beta.memory_stores.memories.update(
    mem.id,
    memory_store_id=store.id,
    content="CORRECTED: Always use 2-space indentation.",
)
```

Code written around upsert behavior should call update for memories that already exist.